Mei has just joined a software reseller as a junior marketer. Her manager handed her a folder with a campaign brief, brand guidelines and top-performing examples, and asked for a full set of launch copy. She isn't sure what to type.

In Claude Cowork, she points Claude at that folder and copies in the recommended prompt for on-brand content:

```
Draft the content set for this campaign: a blog post, landing page copy, a three-email sequence, and ad copy in three lengths. Hold our voice and the approved messaging exactly, and note anywhere the brief was thin so I know what to fill.
```

The prompt asks for every asset at once, makes the guidelines binding, and requests a list of gaps. It works with or without the Marketing plugin. Claude saves each asset to the folder as a separate file.